Family histories at a genealogy service run to dozens of pages, and Claude Opus 4.8 often stops before the last generation is written. The developer wants to pick up from the cut, and wonders whether that requires a newer model.

It doesn't on the Claude API. Resumable Messages, which let one assistant turn span several requests by way of a resumption token, are supported there by Claude Opus 4.8 and by Claude 5 and later models. The feature is in beta on select models, so each request needs the beta header `resumption-2026-10-08` together with `"resumption": {"type": "enabled"}`. The first request carries no token.

If the service later moves to a cloud platform, the developer should check that platform's model list again, because a cloud platform might support fewer models than the Claude API.